**Is this customer approved now? Three steps after an EFS event**

Whether a customer is currently `pending`, `active`, or `rejected` in Enterprise Frontier Safeguards (EFS) can't be read from the webhook that Claude Platform delivers, because a `user_profile.program_status_updated` event comes without any status. Getting the answer takes three steps. First, take the user profile ID from `data.user_profile_id`. Second, retrieve that profile:

```http
GET /v1/user_profiles/{id}
```

Third, read the status from the response's `programs.efs` field, which is `Programs.Efs` for code written in C# or Go.